Security-sensitive apps, apps built on least privilege and apps that need only a few specific permissions are the cases for Zoom's Granular OAuth scopes. Full meeting management or other broad access, a preference for simpler scope management, and the migration of a legacy app are the cases for Classic scopes. This is how the scopes architecture guide in the Zoom plugin, part of Anthropic's knowledge-work-plugins repository, sorts the choice between the two types.